# Runbook: ending Anthropic's access to an EFS bucket

This runbook applies to an S3 bucket created by the CloudFormation template for Enterprise Frontier Safeguards (EFS) on Claude Platform.

**End access.** Read "Stop using your bucket" in Anthropic's documentation first, then delete the stack. That step ends Anthropic's access without removing the storage. The bucket, the bucket policy, the lifecycle rules and the KMS key all remain in your AWS account, and retained data remains until you delete it yourself.

**Know which timers apply to which files.** The lifecycle rules that stay behind follow the template's two expiry parameters.

- Transcripts expire after `TranscriptsExpiryDays`, which is 28 by default, can be 1 to 28, and should differ from the default only if Anthropic supplied another number. Each then lingers 3 days as a noncurrent version.
- Review summaries use that same number, or `ReviewExpiryDays` when it is shorter, and spend at most 3 days as noncurrent versions.
- Other review files (cases, notices and your responses) stay as noncurrent versions for another `ReviewExpiryDays` after they expire, are replaced or are deleted.

**Remove a review file right away.** An ordinary delete leaves the earlier content readable as a noncurrent version. Delete all versions of the file to be rid of it at once.

**Check who else can reach the contents.** Anyone in the account with the ability to create IAM roles, or with broad S3 and KMS rights, can read transcripts, review files and file metadata and can delete files. While the stack is live, such a person can also cut off Anthropic's access, which is worth weighing before sharing the account.

**Record deletions.** With CloudTrail data events turned on for the bucket, each delete made by a role produces an event that names the role and its source identity. Files removed by lifecycle expiry produce no such event.